A pottery studio owner keeps her books in an obscure program and is unsure whether Anthropic's Small Business plugin can reach it.

The `smb-onboard` checklist has Claude ask, "What do you use for bookkeeping?" and then take one of three paths in order, said once with the trade-off in one line:

1. If the plugin has the connector, Claude guides the connection.
2. If not, Claude offers `build-connector`, which checks the connector directory and otherwise connects through Zapier, and says what the connection unlocks and what it costs in setup time.
3. If she does not want the Zapier connection, or has no tool in that category, Claude runs the recipe's zero-connector path (CSV, pasted text) and moves to the next category.

On the third path, when saying what would make the result deeper, Claude names the category, not a product.